Before starting a Claude Certification Program exam, a candidate has to validate their identity, and the exam itself is then taken under supervision, which is what proctoring means. Passing earns a digital badge, issued through Credly by Pearson. The service through which all of these exams for Anthropic's program are delivered is Pearson Professional Assessments.